**Q: I normally expire signed upload URLs after five minutes. I assume that's plenty when Claude uploads a file to my MCP connector?**

Five minutes is too short. When your server returns an upload target (the URL that Anthropic's servers send a file's bytes to) under the experimental `io.modelcontextprotocol/files` extension, keep that URL valid for at least 20 minutes after you return it. If you return several targets, keep them valid for at least 75 minutes. A large file can reach your storage that late.

There is an upper bound too. Each target has to stop working before `requestState` expires. That is the string that matches Claude's second call to your upload request, and it should last about an hour, or about two hours with several targets.